**Stopping per-turn instructions from piling up**

An agent loop that adds a short system reminder on every turn wants three things: old reminders shouldn't accumulate, the prompt cache should stay valid, and later thinking blocks should stay valid too. The Claude API can render such a message for its own turn and then leave it in the history at no token cost. To get this, send the `mid-conversation-system-clear-at-2026-08-21` beta header and add `clear_at: "next_user_message"` to the mid-conversation `role: "system"` message. These are turn-scoped system messages, which went into beta on September 1, 2026.